**Routing a Zoom developer question that touches several products**

A complex Zoom developer query has to be sorted before it can be answered. The partner-built Zoom plugin in Anthropic's knowledge-work-plugins repository handles this by first finding the product signals in the wording, then settling on exactly one primary skill, and then adding secondary skills where authentication, events or deployment edges are involved. A clarifying question is reserved for the case where two routes fit with similar confidence, and it is limited to one short question. This four-step classifying and chaining role belongs to the `zoom-general` skill.